**Three fixes for faulty command metadata**

Validate the YAML, give Bash a command filter, and use a valid model value: these three fixes address typical faults in a Claude Code slash command's frontmatter. A bare `allowed-tools: Bash` should take the filtered form shown below, and `model: gpt4`, which is not a valid Claude model, should become `sonnet`, `opus` or `haiku`.

```yaml
allowed-tools: Bash(git:*)
model: sonnet
```

Together with invalid YAML syntax, these two mistakes make up the "Common Errors" list in the plugin-dev plugin's frontmatter reference.